While setting up texting from his phone to Claude Code, a firmware engineer named Tobias sees a macOS dialog asking for access on behalf of iTerm. He expected it to name Claude Code and wonders whether to refuse.

The dialog belongs to the setup of the iMessage channel, a plugin that pushes iMessage texts into a running Claude Code session. Channels are in research preview, and this one requires macOS. Its server reads the Messages database at `~/Library/Messages/chat.db`, which macOS protects, so the first read triggers a prompt for access. The plugin runs on Bun, and the prompt names whichever app launched Bun, such as Terminal, iTerm, or an IDE. Tobias works in iTerm, which explains the name he sees.

He should click **Allow**. Without this access, the iMessage channel server exits immediately with `authorization denied`.